**Q: Our Claude organization has HIPAA compliance enabled. If Claude Science runs code on our own hardware, our BAA covers it and PHI is fine, correct?**

No. Claude Science is not HIPAA eligible and isn't covered under your Business Associate Agreement (BAA). That includes the code Claude runs on members' computers and on machines they connect to over SSH. You must keep protected health information (PHI) out of Claude Science, wherever the code runs.

For work without PHI, an Owner of a HIPAA organization can let members run code in a virtual machine on their Mac or Windows PC, and on a server or cluster over SSH. Claude Science can't use remote control in HIPAA organizations.